**Recipe: print an ID, a status and a trace URL for each new Managed Agents session (Go)**

*Goal.* Each time a Go program starts a session in Claude Managed Agents (reached through the SDK's `client.Beta` namespace), it should print enough for someone to find that run later.

*Ingredients.* Two objects must exist before the call: an environment and an agent. The value that `client.Beta.Agents.New` hands back is versioned and meant to be reused across sessions. The recipe takes `agent.ID` and `agent.Version` from it, so the session runs on exactly that version.

```go
session, err := client.Beta.Sessions.New(ctx, anthropic.BetaSessionNewParams{
    Agent: anthropic.BetaSessionNewParamsAgentUnion{
        OfBetaManagedAgentsAgent: &anthropic.BetaManagedAgentsAgentParams{
            ID:      agent.ID,
            Version: anthropic.Int(agent.Version),
        },
    },
    EnvironmentID: environment.ID,
    Title:         anthropic.String("Quickstart session"),
    AsyncTools: anthropic.BetaManagedAgentsSessionAsyncToolsParamsUnion{
        OfEnabled: &anthropic.BetaManagedAgentsSessionAsyncToolsEnabledParams{},
    },
})
if err != nil {
    panic(err)
}
fmt.Printf("Session ID: %s, status: %s\n", session.ID, session.Status)
fmt.Printf("Trace: https://platform.claude.com/workspaces/default/agents/sessions/%s\n", session.ID)
```

*Method.* Test `err` first. After a successful call, `session.ID` and `session.Status` are already on the returned value, and no further request is needed to print them. The last line assembles the trace address from two parts, a workspace segment and the session ID.

*Substitutions.* The segment `default` is right only for an API key that lives in the Default workspace. For a key from any other workspace, put that workspace's ID in its place. On Go SDK 2.16.0 and earlier, the union field is spelled `OfBetaManagedAgentsAgents`, with a final "s".